"Can we just switch the address check off?" asks a developer at a furniture retailer whose product manual search tool is being blocked before Claude's request reaches it.

The retailer uses an MCP tunnel in Claude Enterprise, and the tunnel's proxy, which forwards requests to the internal Model Context Protocol (MCP) server, logs `IP validation failed`. The answer is no: IP validation stays on. The first step is to see what the server's hostname resolves to:

```bash
dig +short docs-mcp.example.corp
```

The developer substitutes the real hostname and runs the command on the proxy's host. On a Helm install, it runs from a pod in the cluster. Allowing another address range is the fix only if the address that comes back is legitimate. On a research preview tunnel, this guidance holds for release 3.0.0 and later only.